A sales manager stops Kwame in the hallway and asks him to hook Claude up to a tool her team likes. It is the third such request this week, and Kwame, a systems administrator, has been deciding each one on the spot with no record of what he approved. For Claude Enterprise, Anthropic recommends maintaining an allowlist of approved connectors and extensions, meaning a list of the ones that the organization has cleared for use.

Requests for new connectors or extensions should be routed through the organization's standard IT governance process. Kwame does not need to invent a separate procedure for Claude. He writes down what is already approved, checks the sales manager's request against that list, and sends it through the usual IT review if it is missing. This practice is part of revisiting governance as Claude Enterprise usage grows.